**Line-by-line walkthrough: the Python loop that prints Claude rate limit groups**

One short loop serves every read call in the Python examples for Claude Platform's Rate Limits API, which is part of the Admin API and needs Admin API credentials.

```python
import anthropic

client = anthropic.Anthropic()

rate_limits = client.organization.rate_limits.list()

for entry in rate_limits:
    models = f" ({', '.join(entry.models)})" if entry.models else ""
    print(f"{entry.group.type}{models}")
    for limit in entry.limits:
        print(f"  {limit.type}: {limit.value}")
```

**The call.** `client.organization.rate_limits.list()` reads organization-level limits. Swapping in `client.organization.workspaces.rate_limits.list("wrkspc_01JwQvzr7rXLA5AGx3HKfFUJ")` reads the overrides of that one workspace, and `client.organization.rate_limits.list(model="claude-opus-5-6")` narrows the organization list to the entry containing Claude Opus 5.6. The lines below the call stay as written in all three cases.

**The outer `for`.** Each `entry` is one rate limit group. Iteration requests further pages on its own when there are any, so the script has no paging code.

**The `models` line.** It joins the group's model IDs and aliases into a parenthesized label, and falls back to an empty string when there is nothing to join. The fallback exists for groups that aren't about models. The batch entry in the sample organization response is one:

```json
{
  "id": "rlt_01EyY8kq14eviKJPgepbgBH4",
  "type": "rate_limit",
  "group": { "type": "batch", "id": "rlg_01Wn3pBz6kCg9vHtQ7mLxD5a" },
  "models": null,
  "limits": [{ "type": "enqueued_batch_requests", "value": 500000 }]
}
```

**The first `print`.** It uses `entry.group.type`, which every group has. The batch group above carries no `display_name`, so a label would not work as a heading for it.

**The inner `for`.** Each limiter prints as type and value. For this entry, the output is `batch`, followed by `enqueued_batch_requests: 500000`.